A developer who wants a beta feature inside an asynchronous Claude Message Batch has two changes to make in Go code written for ordinary batches. First, each batch type is swapped for its counterpart with a `Beta` prefix, so `MessageBatchResultsParams` turns into `BetaMessageBatchResultsParams`. Second, the calls move away from `client.Messages.Batches`.

```go
// ordinary: anthropic.MessageBatchResultsParams{}
params := anthropic.BetaMessageBatchResultsParams{}
```

The destination for those calls in the Claude Go SDK is `client.Beta.Messages.Batches`.